**I've hunted for the parameter that enables safety classifier refusals on Claude Platform and can't find it. What am I missing?**

You don't have to enable them. Classifier refusals are listed as "Always on" for the Messages API and for Managed Agents alike. A refusal is what you receive when a safety classifier declines a request: a normal response with no answer or only part of one.

Two qualifiers apply. Only select models have classifier refusals, and the status depends on the API. On the Claude API, they are available on the Messages API and in beta on Managed Agents.

Your work is detection. With the Messages API, check whether `stop_reason` is `refusal` before reading content. With Managed Agents, a refusal ends the agent's turn and the session goes idle, and the idle event's `stop_reason` or `stop_details` has the type `refusal`.